Halfway through a long, multi-line request in Claude Code, a technical writer presses the shortcut he has always used to wipe the current line back to its start. Everything he typed disappears.

He ran into a change made in Claude Code 2.1.111. Before that release, `Ctrl+U` deleted to the start of the line. In 2.1.111 it was changed to clear the entire input buffer, which is all the text in the prompt. The text is recoverable: pressing `Ctrl+Y` restores it.

A neighboring shortcut changed in the same release. `Ctrl+L` already cleared the prompt input, and 2.1.111 made it force a full screen redraw as well. It suits a moment when he wants both an empty prompt and a freshly drawn screen.